To give Claude a path that an authorization server connection doesn't yet list in Claude Tag's federated agent access, change the connection's allowed API paths. The **Path prefixes** field in the **Edit connection** dialog won't do it, since changing that field leaves the path unlisted. Where Claude simply picked the wrong path, ask it to use one that sits under a listed entry. Comparing the request with your recorded **Allowed API paths** shows which fix suits the 403 "request blocked: this credential lists allowed API paths".